A metadata patch for a work item can fail for several reasons: it holds too many keys, one of its keys or values is too long, or it uses a reserved key. In each case the Claude API's beta Update Work Item endpoint responds with HTTP 400 and a message listing every problem by name. The error code for this failure is `invalid_metadata`.